Keg counts and batch schedules at a craft brewery sit behind a local Model Context Protocol (MCP) server that communicates over stdio. To let Claude check stock, the developer wrote Python glue that rebuilds each tool definition by hand and runs every call in a homemade loop.

The Anthropic Python SDK's client-side MCP helpers make that glue unnecessary. `async_mcp_tool(tool, mcp_client)` turns one MCP tool into a Claude API tool, and the SDK's beta tool runner then executes the calls automatically. Install the helpers with `pip install "anthropic[mcp]"`, which needs Python 3.10 or later. Below, `client` is an `AsyncAnthropic()` instance and `mcp_client` is an initialized MCP `ClientSession`.

```python
from anthropic.lib.tools.mcp import async_mcp_tool

tools_result = await mcp_client.list_tools()
runner = client.beta.messages.tool_runner(
    model="claude-opus-5-6",
    max_tokens=1024,
    messages=[{"role": "user", "content": "How many kegs of stout are left?"}],
    tools=[async_mcp_tool(tool, mcp_client) for tool in tools_result.tools],
)
```

The `mcp_servers` API parameter is for remote servers reachable by URL, so it does not fit this local server.